**Schema version and configuration date in the Claude for Manufacturing plant profile**

Claude for Manufacturing is a plugin in the GitHub repository anthropics/claude-plugins-official, published as a reference implementation that is not actively maintained. Its `onboarding` skill records a plant's setup in a config profile, a Markdown block headed `## Plant context` that every other skill reads at run time by heading match. The file `config-profile.md` is the contract for that block. Two fields at the top of the contract's example block track different kinds of change:

```markdown
## Plant context

- **Profile version:** 2
- **Configured:** 2026-09-08
- **Company:** Example Manufacturing
```

`Profile version` describes the schema, meaning the structure of the profile. The contract increments it when the schema changes and leaves it as it is when a value changes. Editing the export folder or the report depth, for example, alters a value, so the version number does not move.

`Configured` is the field that a reconfigure updates. In a reconfigure, the contract directs Claude to put the current value next to the proposed value, to change only what the user confirms, and then to update the `Configured` date. A plant that has revised several values may therefore carry a recent date and the same version number it started with.

Because the version follows the schema, a skill can meet a profile written under an earlier one. The contract's rule for that case is narrow: the skill fills only the fields it needs, and everything else in the older profile is left alone.